Mixing a line of text in with tool output changes how the Claude API counts turns for thinking retention. Only a user message consisting purely of `tool_result` blocks extends the current assistant turn, so a message with anything else begins a fresh one. When a request ends on such a turn-starting message, retaining 1 turn means that no earlier assistant turn keeps its thinking. These rules define `thinking_turns`, the count behind `keep` in thinking block clearing (`clear_thinking_20251015`), a beta context editing strategy enabled with `context-management-2025-06-27`.